**Q: I assumed the Claude for Government sessions list would show an IP address or city for each login. I have two browser entries. How do I work out which computer each one is?**

You can't identify them by device. The **Sessions** tab in the Claude for Government web portal does not include IP addresses, locations, device names or browser details. What it does let you do is tell a browser session from an application session and see when each one started. For two browser sessions, the start time is the clue you have, along with the **this session** label on the one you are currently using. Nothing in the list names the computer behind either entry.